**Exercise set with solutions: upstream IP validation in the MCP tunnel proxy**

In an MCP tunnel on Claude Platform (research preview), the proxy checks the resolved address of an upstream MCP server before dialing it. Work through each problem, then compare.

**1. No allowlist is configured. Which of `10.4.2.9`, `172.20.0.5`, `198.51.100.20` and `127.0.0.1` will the proxy dial?**

The first two. The default, which guards against SSRF (server-side request forgery), admits only the RFC1918 ranges `10.0.0.0/8`, `172.16.0.0/12` and `192.168.0.0/16`. Neither `198.51.100.20` nor loopback falls within them.

**2. What does `IP validation failed: <ip> is not a private address` tell you?**

The upstream's hostname resolved to an address beyond those default ranges. Decide whether the address is legitimate. If it is, add the narrowest covering CIDR to `upstream.allowed_ips`.

**3. The upstream is an ordinary Kubernetes Service, yet that message appears. Why?**

Certain managed distributions assign the Service CIDR outside RFC1918. Run `kubectl get svc kubernetes -n default -o jsonpath='{.spec.clusterIP}'`. If the result is not a private address, find the cluster's Service CIDR and add it to the allowlist.

**4. Write an allowlist for local testing that accepts loopback and keeps the private ranges.**

In `config/mcp-proxy.yaml`:

```yaml
upstream:
  allowed_ips:
    - 10.0.0.0/8
    - 172.16.0.0/12
    - 192.168.0.0/16
    - 127.0.0.0/8       # loopback, for local testing only
```

The value is a YAML list of CIDRs. The three private ranges are repeated because an explicit list replaces the default, and the loopback line is for local testing only.